`bash_code_execution_result` is the `item.content.type` value to check when collecting files that Claude saved to its output directory with the Claude API's code execution tool. It sits inside a `bash_code_execution_tool_result` block, and its `content` list holds one `file_id` per captured file. The Files API downloads each one. In the Anthropic Python SDK:

```python
import anthropic

client = anthropic.Anthropic()
response = client.messages.create(
    model="claude-opus-5-6",
    max_tokens=4096,
    messages=[{"role": "user", "content": "Create a matplotlib visualization and save it as output.png"}],
    tools=[{"type": "code_execution_20250825", "name": "code_execution"}],
)

for item in response.content:
    if item.type == "bash_code_execution_tool_result":
        if item.content.type == "bash_code_execution_result":
            for block in item.content.content:
                name = client.files.retrieve_metadata(block.file_id).filename
                client.files.download(block.file_id).write_to_file(name)
```